**Both `agents.x-k8s.io` versions listed on GKE 1.37.2-gke.1325000, move unfinished. How do I clear `v1alpha1`?**

Check one thing before touching self-hosted Claude Managed Agents' sandbox CRDs. Did step 4 of the `v1beta1` move, which re-stores every object, patch all of them on 1.36.3-gke.1767000 or a later 1.36 version? If not, contact Google Cloud support first, because this fix could leave every object of a type unreadable.

Then run step 5 of the move, which records `v1beta1` as the only stored version:

```bash
kubectl patch crd sandboxes.agents.x-k8s.io --subresource=status \
  --type=merge -p '{"status":{"storedVersions":["v1beta1"]}}'
```

Apply the same patch to `sandboxclaims.extensions.agents.x-k8s.io`, `sandboxtemplates.extensions.agents.x-k8s.io`, and `sandboxwarmpools.extensions.agents.x-k8s.io`.

Repeat `kubectl api-versions | grep agents.x-k8s.io` until `v1beta1` is the only result. Then apply the fix for that state: reinstall the sandbox chart for environments still on `v1alpha1`, and update owner references for the rest.